Marcus, an architect at a retailer, is sketching how Claude will reach six internal systems from Slack without stored passwords. His draft gives each system its own entry point: four services that check Claude's identity token themselves and two OAuth 2.0 servers that swap it for access tokens.

The draft doesn't fit Claude Tag's federated agent access. An organization may have at most 5 registered gateways, a gateway being a service that verifies the identity token on every request, and the token endpoints of authorization servers count toward the same 5. Four gateways plus two token endpoints make six, so Marcus must drop one. He should also know that removing an authorization server leaves its audience address registered as a gateway; the place is freed only after clicking **Remove** in that address's row of the **Gateways** table.